To produce a May 2026 total of connector write calls, a contractor looped over each day, skipped the empty ones and added the rest. The result covered only the last three days of the month yet was labeled as all of May. The Claude API's Get Connector Usage endpoint (Claude Enterprise plan, API key with `read:analytics` scope) has rules for this case.

The fields `read_call_count`, `write_call_count` and `unclassified_call_count` are null, never 0, when the read/write split is not enabled for the organization or the day is before 2026-05-29. A date-range total is the sum of the per-day values, but a window extending before 2026-05-29 has to be treated as null rather than summed over its covered days. Rollup mode applies both rules server-side, so one request replaces the loop. This one returns null for May:

```
GET /v1/organizations/analytics/connectors?starting_date=2026-05-01&ending_date=2026-06-01
```